**Q: I saw something called Ravio while browsing the Claude marketplace. What is it?**

Ravio is a listing in the Claude marketplace for working with compensation data. Its tagline is "Compensation data you can trust, directly in Claude". What you add to Claude from that listing is the Ravio MCP, the connector that links Claude to Ravio's compensation data. Ravio describes that data as compensation benchmarks for People and Reward teams, built from live employee records. The listing carries an "Add to Claude" button and names the tools that the connector offers, such as `find_job_positions` and `create_bands_from_market`. Using the Ravio MCP requires an Admin, HR, Market Analyst, or Recruiter role on a paid Ravio plan.